**Q: I'm writing a parser. What field names should I expect in the 200 response when redacting a memory version on Amazon Bedrock?**

The beta Redact a Memory Version endpoint of the Claude API on Amazon Bedrock responds with a memory version object, meaning one entry in a memory's history. Anthropic's example response has `type` set to `"memory_version"` and these other fields:

- `id`, `memory_id`, and `memory_store_id`
- `content`, `content_sha256`, and `content_size_bytes`
- `created_at` and `created_by`
- `operation`, shown as `"created"`
- `path`, shown as `"/preferences/formatting.md"`
- `redacted_at` and `redacted_by`

Make the parser tolerate nulls. When a redacted version is retrieved, `content`, `path`, `content_size_bytes`, and `content_sha256` are `null`, and the example shows `redacted_at` and `redacted_by` as `null` too.